**Tracing a long Skill operation across three requests**

Some work done by Agent Skills, the folders of instructions, scripts and resources that Claude runs through the code execution tool, does not finish in one Claude Messages API request. The trace below follows a hypothetical run of a custom Skill on `claude-opus-5-6` with the Python SDK.

```python
skills = [{"type": "custom", "skill_id": "skill_01AbCdEfGhIjKlMnOpQrStUv", "version": "latest"}]
tools = [{"type": "code_execution_20250825", "name": "code_execution"}]
messages = [{"role": "user", "content": "Generate and process a large sample dataset"}]
max_retries = 10

response = client.messages.create(
    model="claude-opus-5-6", max_tokens=4096,
    container={"skills": skills}, messages=messages, tools=tools,
)

for _ in range(max_retries):
    if response.stop_reason != "pause_turn":
        break
    messages.append({"role": "assistant", "content": response.content})
    response = client.messages.create(
        model="claude-opus-5-6", max_tokens=4096,
        container={"id": response.container.id, "skills": skills},
        messages=messages, tools=tools,
    )
```

**Request 1** names no container ID, so it creates a container. Suppose it returns `pause_turn`, the stop reason with which the API says it paused a long-running Skill operation.

**Request 2** comes from the first loop pass. The paused content is appended unmodified as an assistant message, which lets Claude continue its turn. The container ID shares one `container` object with the Skills. Had the ID been left out, this request would have run in a new container, and any files written during request 1 would be lost.

**Request 3** repeats the pattern if the operation pauses again. When its stop reason is anything other than `pause_turn`, the next pass breaks out.

The value 10 is an example bound on continuation requests. If all ten passes are used, the last response may still be paused, which checking `response.stop_reason` after the loop reveals.